**We run both a Server-to-Server app and a user-authorized app on Zoom. I figure each needs its own way to cancel an access token. Which calls do I use?**

One call covers both. The zoom-oauth skill in the partner-built Zoom plugin (anthropics/knowledge-work-plugins) says the revoke request works for all authorization types, which in that skill are Account, User, Device and Client Authorization. Pass the access token in the `token` parameter and authenticate with the app's credentials in a Basic header:

```bash
POST https://zoom.us/oauth/revoke?token={ACCESS_TOKEN}

Headers:
Authorization: Basic {Base64(ClientID:ClientSecret)}
```

The response shown in the skill is:

```json
{
  "status": "success"
}
```